**Setup checklist: personalizing Claude Code 2.1.359 on a Windows or Linux machine**

Four additions from the Claude Code release of January 5, 2027 help when you settle into a new computer. Check the installed version with `claude --version`; the items below arrived in 2.1.359.

- [ ] **Bring in MCP servers from Claude Desktop.** The command below gained support for Windows and Linux in this release.

  ```bash
  claude mcp add-from-claude-desktop
  ```

- [ ] **Review the bundled skills.** Skills that ship with Claude Code, such as `/batch`, `/loop` and `/code-review`, were added to the Built-in tab of `/plugin`. Someone who never runs `/loop` can turn it off there and leave the others on.

- [ ] **Choose the key for suggested prompts.** Claude Code can offer a suggested prompt, and a key accepts it. The release made that key changeable by adding `promptSuggestion:accept` to `keybindings.json`. Its context is `PromptSuggestion`.

- [ ] **Learn the session-only switch for fast mode.** The `/fast` dialog gained the `s` key. Pressing it turns fast mode on or off for this session only, which suits a one-off trial on a single task.

Each item lives in a different place:

| Goal | Where to go |
|---|---|
| Add servers from Claude Desktop | `claude mcp add-from-claude-desktop` |
| Turn off a bundled skill | `/plugin`, Built-in tab |
| Change the accept key | `keybindings.json` |
| Toggle fast mode for one session | `/fast`, then `s` |